The AgentsVerify plugin, found in the Claude marketplace, comes with a single connector. That connector is named Agentsverify, spelled with a lowercase "v" unlike the plugin's own name, and it connects to api.agentsverify.dev. AgentsVerify itself is the plugin whose listing describes verifying email lists before outreach.